**Retiring a model and retiring a beta: two different failures**

Claude Platform can withdraw a whole model or only one beta capability of a model, and April 2026 had an example of each. The two cases break an application in different ways.

A model retirement affects all traffic to that model. On April 20, 2026, Anthropic retired Claude Haiku 3 (`claude-3-haiku-20240307`), and from that day every request naming it returned an error. Prompt length made no difference. The recommended upgrade was Claude Haiku 4.5.

A beta retirement is more selective. On April 30, 2026, Anthropic retired the 1M token context window beta for Claude Sonnet 4.5 and Claude Sonnet 4. The context window is the amount of text, counted in tokens, that a request can give the model, and the beta had enlarged it through the `context-1m-2025-08-07` header. After the retirement, that header had no effect on those two models. The error came from size: a request exceeding the standard 200k-token context window failed.

Consider a service on Claude Sonnet 4.5 that summarizes books. A 90k-token novel fits within the standard window, while a 450k-token trilogy is over the limit, so after April 30, 2026 the trilogy returned an error whether or not the header was sent. A test suite made only of short inputs would not have exposed the change.

For long inputs, the migration targets were Claude Sonnet 4.6 and Claude Opus 4.6. Both included the 1M context window at standard pricing, and neither needed a beta header for it.